Claude's reply arrives in Python as a message made of content blocks rather than as a bare string. Printing the text therefore means looping over `message.content` and checking that `block.type == "text"` before reading `block.text`. In synchronous code, the message itself comes from `client.messages.create(...)`, called on the `Anthropic` client of the Anthropic Python SDK.

```python
from anthropic import Anthropic

client = Anthropic()
message = client.messages.create(
    model="claude-opus-5-6",
    max_tokens=1024,
    messages=[{"role": "user", "content": "Hello, Claude"}],
)
for block in message.content:
    if block.type == "text":
        print(block.text)
```